**Revoking a grant for one person or for a whole role**

How a Claude Enterprise organization withdraws access to an Anthropic-issued grant depends on how many people are affected. For a single member, the change is to group membership: remove that member from the groups assigned to the custom role. To take the grant off the role altogether, an Owner or Primary Owner edits the custom role, unchecks the grant and saves. That checkbox is located in the role's Grants section.